**Which fields can go inside `platformOverrides` in Claude Desktop on 3P? Anything from the entry?**

Only a short list, and it depends on the kind of `managedMcpServers` entry. `platformOverrides` holds per-operating-system replacements under `win32`, `darwin` and `linux`.

A local (`stdio`) entry can repeat `command`, `args`, `env`, `envHelper` and `envHelperArgs`. A remote or web search entry can repeat `headersHelper` and `headersHelperArgs`, and `headersHelper` should appear in the override only when the entry itself sets it too.

Stay within those fields and check the block before deploying, since Claude Desktop on 3P drops the server on every operating system when any one of them has a mistake.